A team is porting a command-line log analyzer from Python to Rust. In the Python version, one SDK helper ran their file-search function whenever Claude asked for it and kept the conversation going. The developer cannot find a matching helper in Rust.

That helper is the tool runner, a beta feature of the Claude API SDKs that runs tools, handles the request/response cycle and manages conversation state. It is available in the Python, TypeScript, C#, Go, Java, PHP and Ruby SDKs. The Rust SDK does not have one.

Rust applications use the manual tool-use loop instead. In that loop the application's own code handles Claude's tool calls, the tool results and the conversation, so the ported analyzer needs to implement those steps itself.